**The evaluation cell: raw and resolved scores**

The evaluation cell in the Claude Cookbook's knowledge graph guide (Python) scores two sets side by side against the gold labels. One is raw extractor output. The other is the same entities after passing through `alias_to_canonical`, the lookup from entity resolution that maps a name variant to its canonical form. Resolved recall climbs when the chosen canonical form matches gold verbatim or is known to the alias map (`alias_map.json`, applied by `norm`).

```python
def norm(name: str) -> str:
    lower = name.lower().strip()
    return ALIASES.get(lower, lower)

raw = {norm(e["name"]) for e in raw_entities if e["source_doc"] == doc_title}
resolved = {
    norm(alias_to_canonical.get(e["name"], e["name"]))
    for e in raw_entities
    if e["source_doc"] == doc_title
}
```